Lena, a site reliability engineer, mentioned `@claude` on her incident timeline and got no answer on the page. The timeline is an artifact, a live page her Claude Code session published to claude.ai, and her session's permission mode explains the silence. In Claude Code v2.1.228 or later, Claude reads the thread and replies on its own if the mode lets it post without asking. Outside plan mode, when posting would need approval, the session shows:

```text
Comments are waiting on Artifact: <name>
```

Claude then asks for approval twice: once to read the thread and again to post the reply. Lena returns to her session and approves both requests. A later comment may bring no notice; in that case she asks Claude to read and reply.